**Q: Terraform won't destroy my `anthropic_skill`. Why, and how do I remove it?**

The likely cause is `deletion_protection`, a Boolean argument of the `anthropic_skill` resource in the Anthropic Terraform provider. It defaults to `true`, and while it is `true` Terraform refuses to destroy or replace the skill, since either operation deletes it.

Removing the skill takes two steps, in order. First add this line to the resource and apply that change:

```terraform
deletion_protection = false
```

Only after that apply can you destroy the skill or make a change that replaces it, such as a new `display_name`. Destroying or replacing the skill deletes every published version.